To guard against overuse inside a Claude API organization, an administrator can cap both how much each workspace spends and how fast it uses the API. These caps are workspace limits, and they cannot push usage beyond what the organization itself is allowed. Two exceptions apply. Rate limits can't be configured per workspace on Claude Platform on AWS, and spend limits are unavailable for the default workspace on both Claude Platform on AWS and Claude Models on Google Cloud (Anthropic managed).